A pharmacology postdoc is tired of summaries that say a drug "beat placebo" without counts or a range of uncertainty. The trial cards in the Clinical Trial Forecast skill, from the anthropics/life-sciences GitHub repository, are meant to be more specific. A card is a summary of one trial in at most 250 words, and the skill's `trial_checklist_condense` prompt defines its results field for Claude as:

```
headline results per arm (responder n/N or mean±SD, placebo-adjusted difference with CI) or expected readout
```

Each arm's result appears either as responders out of the total (n/N) or as mean plus or minus standard deviation, together with the placebo-adjusted difference and its confidence interval. The alternative for this field is the expected readout. The figures must come from the trial's item files and registry summary, since the prompt tells Claude not to invent facts beyond them.